Halfway through an afternoon session in Claude Code, a data analyst named Wen adds a new command file to the plugin she maintains for her group. She asks a colleague whether Claude Code keeps watching the plugin's folders and picks up additions as they appear.

The component-patterns reference in the plugin-structure skill, part of Anthropic's plugin-dev plugin, addresses the timing directly: "Component registration happens during Claude Code initialization, not continuously." Registration is the step that makes a plugin's components, such as commands, agents and skills, available to Claude Code. The reference places it in the discovery phase, which runs when Claude Code starts, after Claude Code has scanned the enabled plugins, found their components and parsed their definitions. Wen should therefore think of registration as a startup event rather than as something that goes on throughout her session.